**Twenty matches at most: element lookup by description**

Twenty is the largest number of elements that one description-based lookup returns in Claude's browser use tool (`browser_toolset_20260801`). Claude describes what it wants in ordinary words, for example:

```json
{ "query": "search field" }
```

Your application, which runs the browser, answers with the matching elements, each carrying a bracketed reference in the style of `[ref_2]`. Those tags look the same as the ones in a full accessibility-tree read from `read_page`. The member behind this lookup is `find`, and keeping its output within 20 entries falls to your code rather than the API.